**Updating the Okta token for a shell that stays open**

An engineer who leaves a terminal open all day and uses the `ant` CLI with Okta federation to the Claude API should schedule a job that periodically requests a new Okta token and overwrites the token file. The update is picked up because the CLI rereads the file on each Workload Identity Federation exchange, the step that swaps the Okta token for an Anthropic access token. The file's location is given by `ANTHROPIC_IDENTITY_TOKEN_FILE`.